`/ship` and `/steward` don't start in some kinds of Claude Code session, such as `claude -p`. There, these commands for opening and watching pull requests print `Nothing started. Claude Code's built-in /ship doesn't start in this kind of session`, or the same text for `/steward`. Start Claude Code in a terminal instead and type the command at its prompt:

```bash
claude
```